**Exercise: six attempts to assume an EFS role, allowed or refused**

These cases test the trust policies of the transcripts and review roles in the CloudFormation template for an Enterprise Frontier Safeguards (EFS) customer-held S3 bucket. Unless a case says otherwise, the caller is in AWS account `804820989669`, its `aws:PrincipalOrgID` is Anthropic's AWS organization, and it sends the correct external ID. Both roles require all three. The source identity names the session's job, and CloudTrail records it.

1. **`anthropic-review-broker-cases` assumes the transcripts role as `anthropic-efs-transcripts`.** Refused. The transcripts role trusts names matching `anthropic-storage-broker-*`. The pattern `anthropic-review-broker-*` belongs to the review role.

2. **`anthropic-storage-broker-transcripts` assumes the transcripts role as `anthropic-efs-transcripts-removal`.** Allowed. It is the one role exempt from that policy's Deny statement, `OnlyNamedRolesMayRemove`.

3. **A different `anthropic-storage-broker-*` role tries the same removal identity.** Refused. It fits the trusted pattern, but the Deny applies to everyone except the named role.

4. **`anthropic-review-broker-aws` assumes the review role as `anthropic-efs-review-removal`.** Allowed. The review role's `OnlyNamedRolesMayRemove` exempts this role and `anthropic-review-broker-cases`.

5. **The stack has a user profile ID, and the caller sends `anthropic-efs:${OrganizationId}` as `sts:ExternalId`.** Refused. That short form applies only when there is no user profile ID. Here the policy expects `anthropic-efs:${OrganizationId}:${UserProfileId}`.

6. **A review broker asks the review role for the identity `anthropic-efs-verify`.** Refused. Each role permits `sts:SetSourceIdentity` with its own three identities only, which for review are `anthropic-efs-review-cases`, `anthropic-efs-review-responses` and `anthropic-efs-review-removal`.

One more condition applies to every case. A role under a path is excluded by this line in both policies:

```yaml
ArnNotLike: {"aws:PrincipalArn": "arn:aws:iam::804820989669:role/*/*"}
```